**Why an investment memo in Claude draws on two data providers**

A memo on a single company needs hard numbers and also a sense of where the company stands among its rivals. In Claude, these come from different integrated sources. Peer comparisons and a map of business relationships, which together show competitive positioning, are what S&P Global contributes. The underlying financial figures, such as revenue, operating margins and free cash flow, are retrieved from Daloopa. A user planning to combine them should expect that either provider might need its own API key or subscription.